For months, a consumer goods company's digital director has had a shopping assistant stuck at the concept stage, and she is weighing outside help. Accenture, one of the partners working with Anthropic on its commerce agent blueprint, addressed this gap in a testimonial. The blueprint is a repository of harnesses, patterns, guardrails and reference shopping and merchant agents built on Claude. Accenture called it "a proven starting point that can help organizations accelerate deployment" and build differentiated experiences that increase customer satisfaction, loyalty and growth. Accenture added that, combining the blueprint with its deep retail and consumer goods expertise, it can help clients move from concept to production and realize value from agentic AI faster. These are Accenture's claims, quoted in Anthropic's article "Building commerce agents with Claude."